Output ending in `polling env=env_...` is the sign that the host in the OpenShell sandbox quickstart for Claude Managed Agents has started correctly. By then the OpenShell gateway, which is the local service that creates sandboxes, has been checked, the image named `shs-openshell` has been built, and the poller for the self-hosted environment's work queue is up. All three jobs belong to one script, which stays running in its terminal while sessions are created from another: `./start.sh`.